**SWE agents compared with compliance and claims agents in the "Claude Code for Financial Services" webinar**

Three kinds of agent appear in the claude.com webinar "Claude Code for Financial Services": SWE (software engineering) agents, compliance agents, and claims agents. The webinar's description sorts them into two groups by the job they do.

| | SWE agents | Compliance and claims agents |
|---|---|---|
| Stated purpose | Accelerate development | Automate complex review processes |
| Tools demonstrated | Claude Code and the Agent SDK | Claude Code and the Agent SDK |
| How they are presented | Live demonstrations of real workflows | Live demonstrations of real workflows |
| Deployment guidance | Best practices for production | Best practices for production |

Purpose is what separates the two groups. One is aimed at the pace of development work, and the other at review processes that the description calls complex.

The rest of the treatment is shared. Viewers are taught how to build agents for financial services (FSI) workflows using Claude Code and the Agent SDK, and the best practices for production deployment are listed for all three agent types together.

Alongside the demonstrations and the instruction, the webinar reports on peers. It covers how other financial services teams are putting Claude Code and the Agent SDK into production. One of its listed learning points is "Practical approaches other financial services engineering teams are using to accelerate development," which is the same goal that the description assigns to SWE agents.